Some tool calls kick off work that takes a long time to finish. In new chats in the unified Claude experience, and in Claude Code on the web, such work can now run in the background: an MCP tool call starts the long-running task, and Claude collects the result when it is ready. The condition is that the connector in use supports tasks. The Claude changelog announces this under the heading "MCP tools start background tasks".